Local development and scripting against the Claude API are what the browser-based OAuth sign-in of the `ant` CLI is designed for. It authenticates you against the Claude Console. Unattended workloads (CI, servers, containers) belong with Workload Identity Federation instead. A person working on a remote host, or anywhere lacking a local browser, can still sign in interactively by opening a printed authorize URL and pasting the returned code into the terminal. The command is `ant auth login`, and the flag for that browserless route is `--no-browser`.

```bash
ant auth login --no-browser
```